Product Discernment is the type of Discernment in the AI Fluency framework that looks at an AI's actual outputs and judges their quality. Claude Academy's AI Fluency Framework Foundations course lists four qualities to check: accuracy, appropriateness, coherence and relevance. Discernment is the framework's broader competency of thoughtfully evaluating AI, and the Product type focuses on what the AI delivered.